**An error-free Claude for M365 export can still be incomplete**

Finishing cleanly does not prove that a Windows export captured all of a user's Claude for M365 data, and reusing an output folder overwrites the previous export. Before reimaging a PC or clearing its add-in cache, an administrator therefore hand-copies all stores under Office's `Wef\webview2` folder. Stores may also sit elsewhere, because reversing a store swap moves them out of the Office folder. Look across the drive, excluding the Office and output folders, and place each set found in a fresh subfolder with its origin noted. The name prefix to search for is `https_pivot.claude.ai_0`.